**Getting replies to the right conversation in a Claude Code channel**

An inbound chat message reaches Claude in a `<channel>` tag whose attributes can include a `chat_id`. For the answer to return to that conversation, Claude should be told to use the channel's reply tool and to hand that attribute back. In a two-way Claude Code channel, an MCP server feature in research preview, this guidance is written in the `instructions` field of the `Server` constructor, as in this TypeScript:

```ts
const mcp = new Server(
  { name: 'webhook', version: '0.0.1' },
  {
    capabilities: { experimental: { 'claude/channel': {} }, tools: {} },
    instructions: 'Messages arrive as <channel source="webhook" chat_id="...">. Reply with the reply tool, passing the chat_id from the tag.',
  },
)
```